Can a follow-up request to Claude contain just the newest messages? It can when the Messages API is keeping the conversation, which is what the beta feature called message threads provides. That doesn't remove the need for the application's own complete copy of the conversation, because what the API keeps in a thread is short-lived and is held on a best-effort basis.